**Q: Two small Claude Code wishes: ping my phone when something's worth knowing, and keep the newest output in view. Settings for these?**

Both exist. `agentPushNotifEnabled` lets Claude send a push notification to your phone when it decides to, so Claude is the one choosing when a notification goes out. `autoScrollEnabled` follows new output to the bottom, and it applies to fullscreen rendering.

Either key can go in any Claude Code settings file. Your choices are user settings (`~/.claude/settings.json`), project settings (`.claude/settings.json`), local settings (`.claude/settings.local.json`), and the managed settings that an organization deploys.